**An existing `project_tag_value` comes back unchanged**

`project_tag_value` represents one entry on a project tag key's list in the beta Admin API for Claude Enterprise. A tag key is a category for labeling claude.ai projects. When an add request names a value that is already listed, the API returns the existing object as it stands, which makes repeats harmless:

```json
{
  "type": "project_tag_value",
  "project_tag_key_id": "tkey_011CApj74oBi3YEPAowfXi4W",
  "value": "CC-4410",
  "created_at": "2026-12-01T17:15:42Z",
  "archived_at": null
}
```

A timestamp in `archived_at`, in place of `null`, means that the value is archived.